**Q: Apart from speed, what does Claude gain when I break a big task into separate simultaneous requests?**

One gain is focused attention. In a parallelization workflow, a complex task is divided into specialized sub-tasks that run at the same time, and their results are combined in a final request. Within each sub-task, Claude can concentrate on one specific analysis instead of juggling multiple complex considerations. A request that asks only whether a part suits ceramic gives Claude a single evaluation to perform. A prompt covering six materials together makes it handle all their pros and cons at once, which might distract it.